**Code Review: "Upgrade `anthropic` Python SDK from 0.x to 1.x"**

The pull request under review edits Python source files that call the Claude API and changes one line in `requirements.txt`:

```
anthropic>=1,<2
```

**Comment 1, on the pin.** The specifier `>=1,<2` holds the package on the 1.x major version, and it is the accepted fallback when published releases cannot be looked up. The description says the author worked offline, so please mark the pin as unverified there. Once online, run `pip index versions anthropic` to confirm that 1.x is published and to see the newest 1.x release, which is the version to target.

**Comment 2, on missing files.** This repository also has a `pyproject.toml` that declares `anthropic` and a `uv.lock`, and neither appears in the diff. Dependency manifests and lockfiles are part of this upgrade. In other projects the same check covers `setup.py`, `setup.cfg`, `Pipfile` and `poetry.lock`.

**Comment 3, on the interpreter.** The manifest still allows Python 3.9 in `requires-python`. SDK 1.x needs Python 3.10 at minimum, so the floor has to move up.

**Comment 4, on completeness.** Please install 1.x and attach the output of `pyright` or `mypy`. Nearly all the edits that this upgrade requires are mechanical, and a type checker reports almost every one of them when it runs against the 1.x package. Comparing its errors with the list of call sites you changed will show most omissions. It will not show all of them, so also compare the diff with `MIGRATION.md` in the SDK repository, which is the authoritative change list for the upgrade.